`CURL_CA_BUNDLE` and `NODE_EXTRA_CA_CERTS` let a Claude Code install on macOS or Linux trust a TLS-inspecting corporate proxy. The first covers the install script's `curl` downloads; the second covers the `claude install` command that the script then runs. Point both at a PEM file holding the proxy's root CA certificate, which IT can supply, and run the script in the same terminal:

```bash
export CURL_CA_BUNDLE=/path/to/corporate-ca.pem
export NODE_EXTRA_CA_CERTS=/path/to/corporate-ca.pem
curl -fsSL https://claude.ai/install.sh | bash
```

If certificate errors persist, ask IT for a file with both the public root certificates and the proxy's full CA chain, and set both variables to it.